**Q: How strict should the subject check on Claude Tag federated tokens be? Exact match, prefix, something else?**

The strongest form accepts only the exact subjects of your own agents. The minimum form requires the token's subject to start with your **Subject prefix**, including the `/agent/` at the end:

```
wimse://identity.anthropic.com/org/<your organization ID>/agent/
```

A gateway, an authorization server, or a Google Cloud attribute condition has an alternative: it can pin the `iss` and `tenant` claims instead, since `tenant` carries the same organization ID. Some form of this check is required for every Federated agent access connection type, because all Claude Tag organizations' tokens come from the same issuer.